**`bundle_id: the on-call bundle is edited in claude.ai`. Is this a problem with my key's scopes?**

No, a missing scope would be a `403` with the code `api_key_scope_missing`. The message you quoted belongs to `bundle_on_call`, a Bundle error with status `400` in the Claude Tag API, which is in beta and open to Claude Enterprise organizations only.

It tells you that the Bundle in your request belongs to your organization's on-call setup. That Bundle is edited in claude.ai and not through the API. The refusal applies even when your request would leave every value as it is, so adjusting the request body won't get it through. Open the Bundle in claude.ai and make the change there.